**I only publish a link to my MCP server in the official MCP Registry. Do the terms even apply to me, and under which law?**

Yes, they apply. The Official MCP Registry Terms of Service, effective 2025-09-02, govern both access to and use of the Registry hosted at https://registry.modelcontextprotocol.io/ or a successor location. That reach includes submitting or publishing Model Context Protocol (MCP) servers, references to MCP servers, and data about those servers or their developers, along with related conduct. The terms use the label "Registry Data" for this submitted server and developer information. A reference to your server therefore falls within scope.

As for jurisdiction, the laws of the State of California govern the terms.